**Q: I'm just starting with the Zoom Video SDK on Linux in C++. Which class is the entry point, and how do I start it up and shut it down?**

A: The entry point is `IZoomVideoSDK`, the main interface of the Zoom Video SDK for Linux. The Linux API reference in the video-sdk skill of the partner-built Zoom plugin for Claude describes it as the main singleton object for session creation, callbacks and features. It has two lifecycle methods:

```cpp
virtual ZoomVideoSDKErrors initialize(ZoomVideoSDKInitParams& params) = 0;
virtual ZoomVideoSDKErrors cleanup() = 0;
```

`initialize` takes a reference to a `ZoomVideoSDKInitParams` struct, which carries the initialization settings, and `cleanup` takes no arguments. Both methods return a `ZoomVideoSDKErrors` value.